A sector analyst covering retailers finds that his price target values one chain more richly than it has usually traded, and more richly than its rivals. He has to decide whether that needs defending.

Two sanity checks in Task 3 (Valuation Analysis) of the initiating-coverage skill, from Anthropic's anthropics/financial-services repository, apply. The historical multiple check asks whether the implied multiple, the valuation ratio that the target works out to, is in line with the company's historical trading range. If it is not, the analysis must explain why. The peer comparison check asks whether a premium or discount versus peers is justified by fundamentals, and it names three to examine: growth, margins and market position. For the retailer, that means writing down the reason for the break from history and testing the premium against those three factors.